**When Claude refuses `include` targets**

An `include` target is a file target with `credentials` set to `"include"`, which asks Claude to send or get the file with the tool call's `Authorization` header. It is part of the experimental `io.modelcontextprotocol/files` MCP extension. Claude refuses such a target when it calls the MCP server without an `Authorization` header, and when the connector's directory listing says that the connector handles personal health data. It also refuses `include` targets for some other connectors. Where Claude refuses them, set `credentials` to `"omit"` and make the URL carry its own authorization.